**Our agent relies on half a dozen Claude API features. What survives a move to async tools?**

Most of them do. Async tools on the Claude Messages API let you answer a slow call with a `tool_result` whose `status` is `"running"` and send the outcome later.

- **Supported:** prompt caching, thinking blocks in earlier responses, token counting, context editing, compaction at a token threshold, structured outputs, mid-conversation tool changes and the advisor tool. Forced tool use is supported where the model and the thinking setting allow it.
- **Supported with limits:** server-side fallback, the `thread` field, server tools, the MCP connector and programmatic tool calling. Calls of those last three can't be async.
- **Not available:** batch processing and compaction on demand.

If your agent depends on batches or on the `compaction` parameter, that part needs a different design.